**Writing added vulnerability categories well**

A well-written custom category states clearly what counts as each vulnerability and says why it is one in the team's own environment. Where possible it also describes specific attack scenarios. Authors should compare their categories with the default ones to prevent redundancy, and leave out anything not relevant to their codebase. Specificity, context, examples, no duplicates and focus are the five best practices that the Claude Code Security Reviewer GitHub Action's documentation gives for custom security scan instructions.